**`permissions.denyInsteadOfPrompting` and permission hosts**

`permissions.denyInsteadOfPrompting` (Claude Code v2.1.319 or later) stops Claude Code from asking permission hosts, meaning your `canUseTool` callback or `--permission-prompt-tool`. To approve calls from code while it is on, answer from a `PermissionRequest` hook. The hook doesn't see everything: some calls are denied before any hook is asked, such as `rm -rf ~` in `auto` mode when no ask rule covers it.